"Archive it and the secret is gone" is a line in a podcast-hosting company's runbook, written while its publishing agent ran on hosted Claude Managed Agents. The team has since moved to its own server and wonders whether the line still holds.

On the hosted service it does: archiving a vault or credential purges its secrets. A self-hosted Claude Managed Agents server makes no such guarantee, and a secret can survive in two cases.

- The server uses a secret manager and deletion there fails. The archive or delete request succeeds anyway. Look in the server's log for a failed removal with the credential's ID, then delete the secret by hand.
- The secret manager retains deleted secrets. AWS Secrets Manager and Azure Key Vault let you recover a deleted secret until its recovery period ends.

The runbook needs both cases added.